Tomasz maintains the backend of an event-streaming product built on the Zoom Video SDK. He has written helpers for two report calls already and, following their spelling, is about to type a third path with an underscore in the middle to fetch the log of operations. That guess would not match the listed path. In the Zoom Video SDK API, the operation logs report comes from a segment written as one word, `operationlogs`, and its operation ID is `vsdkReportOperationLogs`. Its neighbours `cloud_recording` and `webhook_logs` do use underscores:

```
GET /videosdk/report/operationlogs
GET /videosdk/report/cloud_recording
GET /videosdk/report/webhook_logs
```

The endpoint inventory in the partner-built Zoom plugin for Claude takes these paths from the official Zoom API Hub `paths` object, so Tomasz copies the path from there and prefixes it with `https://api.zoom.us/v2`.